# Tracing the `messages` Slice Through a Tool Loop in Go

Watching one variable makes tool use in the Anthropic Go SDK easier to follow. Consider a ferry-schedule assistant on the Claude API with a `next_departure` tool, and suppose its first response requests that tool twice, once per port.

**Start: one entry.** The slice holds the traveler's question:

```go
messages := []anthropic.MessageParam{
	anthropic.NewUserMessage(anthropic.NewTextBlock("When do ferries leave the north and south ports?")),
}
```

**Pass 1: three entries.** The request carries `Messages` and `Tools`. When the response arrives, `messages = append(messages, message.ToParam())` records it as entry two. The program then runs each requested call, where `NextDeparture` is the application's own function:

```go
toolResults := []anthropic.ContentBlockParamUnion{}
for _, block := range message.Content {
	switch variant := block.AsAny().(type) {
	case anthropic.ToolUseBlock:
		var response interface{}
		switch block.Name {
		case "next_departure":
			var input struct {
				Port string `json:"port"`
			}
			err := json.Unmarshal([]byte(variant.JSON.Input.Raw()), &input)
			if err != nil {
				panic(err)
			}
			response = NextDeparture(input.Port)
		}
		b, err := json.Marshal(response)
		if err != nil {
			panic(err)
		}
		toolResults = append(toolResults, anthropic.NewToolResultBlock(block.ID, string(b), false))
	}
}
if len(toolResults) == 0 {
	break
}
messages = append(messages, anthropic.NewUserMessage(toolResults...))
```

Each result is built from its block's `ID` and the marshaled JSON. Both results travel in entry three, a single user message. `anthropic.NewUserMessage` built entry one from a text block and builds entry three from tool result blocks.

**Pass 2: four entries.** All three entries are resent, and `Tools` is supplied again. Suppose this response contains only text. `ToParam()` adds it as entry four, `toolResults` stays empty, and the length check ends the loop.